# Troubleshooting the Claude Office add-in's Bedrock setup: existing resources and rejected tokens

These questions come up when running `/claude-for-msft-365-install:setup`, the wizard in Anthropic's claude-for-msft-365-install plugin, against an AWS account. The wizard registers Entra as an OIDC provider and creates the IAM role `ClaudeBedrockAccess`, whose trust policy has an `aud` condition listing the app client IDs that it accepts.

**`create-open-id-connect-provider` failed with `EntityAlreadyExists`. Is the setup broken?**
No. A provider for that issuer is already in the account, and the role will trust it. Its ARN is deterministic: `arn:aws:iam::<account>:oidc-provider/<issuer>`. If the provider lacks a client ID, add it with `aws iam add-client-id-to-open-id-connect-provider`.

**The role exists too. What needs checking?**
Its trust policy's `aud` condition has to list the app's client ID. Be careful with the edit, since `aws iam update-assume-role-policy` replaces the whole trust policy. Start from the current document:

```bash
aws iam get-role --role-name ClaudeBedrockAccess --query Role.AssumeRolePolicyDocument
```

**Which client ID should be listed?**
The wizard's `CLAUDE_APP_ID` variable defaults to Anthropic's app, `c2995f31-11e7-4882-b7a7-ef9def0a0266`. A manifest that sets `graph_client_id` to the organization's own Entra app changes the answer. The add-in signs in as that app, so its client ID becomes the ID token's `aud`, and AWS turns the token away unless that ID is listed. Use the organization's app ID as `CLAUDE_APP_ID` instead.

**We have two manifests, one on our app and one on Anthropic's. Now what?**
List both. The provider takes `--client-id-list "<id1>" "<id2>"`, and the trust policy's `aud` condition takes the array `["<id1>", "<id2>"]` as its value.